**Five settings behind a read-only bug-hunting agent**

To search a C source tree for memory-safety bugs, an agent needs a model, a directory, ground rules and file tools. The vulnerability detection agent in the Claude Cookbook (April 22, 2026) picks `claude-opus-4-7`, stored as `MODEL_NAME`, works in `TARGET_DIR`, appends the assessment scope `ENGAGEMENT_CONTEXT` to Claude Code's default prompt, allows three file tools and blocks the shell. In the Python Claude Agent SDK, those choices become a `ClaudeAgentOptions` value:

```python
find_options = ClaudeAgentOptions(
    model=MODEL_NAME,
    cwd=str(TARGET_DIR),
    system_prompt={"type": "preset", "preset": "claude_code", "append": ENGAGEMENT_CONTEXT},
    allowed_tools=["Read", "Grep", "Glob"],
    disallowed_tools=["Bash"],
)
```

One call, `query(prompt=FIND_PROMPT, options=find_options)`, starts the search. Pointing it at real code requires authorization.